# Worked example: placing and writing one marketed competitor

Suppose Claude is following the synthesis instructions of asset-comps, a workflow in Anthropic's anthropics/life-sciences repository, to map competitors of a subject asset, the drug being studied. One rival is a marketed drug at Level 2 on the workflow's Level 1 to 4 grading, and the subject asset is likely to be compared with it.

The first decision is the heading it goes under. If the indication is gout, a chronic disease with escalation, the map runs 1L → 2L → 3L → Pipeline to show the treatment ladder and the subject asset's place on it, so the rival sits under its line of therapy. In oncology with biomarkers it would sit under a patient segment such as ALK-positive, since drugs compete within segments. For a rare disease with several approaches to one endpoint, the heading would be a mechanism class such as gene therapy.

Next comes one paragraph of 3-6 sentences. A single sentence gives the mechanism. Efficacy is covered with specific numbers and safety with incidence rates, leaving out any already shown in the drug's table row. Limitations say who can't use the drug and where it falls short, and positioning says when physicians use it.

Each efficacy or safety figure is stated with its trial, population, line of therapy and comparator. Calling the rival "ahead of" the subject asset would refer to development timing alone.

Finally, efficacy numbers, safety warnings and approval dates are linked as `[claim text](source_url)`, with `source_url` copied from the findings and never made up. A figure from licensed data is instead identified as licensed in the text and cited by number in the Sources list.